Get Google-Managed Data Controls is a beta endpoint of the Claude API that reads one user profile's settings for Claude on Google Cloud's Agent Platform. It returns the profile's encryption keys and storage buckets, together with the status of each region. Its single path parameter, `user_profile_id`, is the ID of the user profile, a string that begins with `uprof_`. Requests need the endpoint's beta value in the `anthropic-beta` header.

```http
GET /v1/user_profiles/{user_profile_id}/providers/google/data_controls
anthropic-beta: google-managed-data-controls-2026-09-01
```